The Cloudflare Workers example in the Zoom plugin's Web SDK Embedding guide for Claude adds the COOP (Cross-Origin-Opener-Policy) and COEP (Cross-Origin-Embedder-Policy) headers to a fetched response. It handles the `fetch` event, fetches the original request, copies the response, sets both headers on the copy and returns it.

```javascript
addEventListener('fetch', event => {
  event.respondWith(handleRequest(event.request));
});

async function handleRequest(request) {
  const response = await fetch(request);
  const newResponse = new Response(response.body, response);
  newResponse.headers.set('Cross-Origin-Opener-Policy', 'same-origin');
  newResponse.headers.set('Cross-Origin-Embedder-Policy', 'require-corp');
  return newResponse;
}
```